**My PATH is one enormous line and I can't read it. Is there a quick way to see whether Claude Code's folder is in there on Linux?**

Split PATH into one entry per line and filter for the Claude Code install folder. This works on macOS and Linux:

```bash
echo $PATH | tr ':' '\n' | grep -Fx "$HOME/.local/bin"
```

There are two possible results. If it prints `/home/you/.local/bin` or `/Users/you/.local/bin`, the install folder is already in PATH, the list of directories your shell searches for programs. In that case move on and check for conflicting Claude Code installations.

If it prints nothing, the folder is missing from PATH. Add `~/.local/bin` to it through your shell's configuration file so that the shell can find `claude`.